Noor has finished coding a Python MCP server for her school's timetable system and wants a quick way to confirm it works before handing it to colleagues.

The Testing group, the last part of the Quality Checklist in the mcp-builder skill's Python MCP guide from anthropics/skills, gives her four checks. First, the server should run successfully with this command, using her own file name:

```
python your_server.py --help
```

Second, all imports should resolve correctly. Third, sample tool calls should work as expected, so she tries a few real requests, such as looking up one class's schedule. Fourth, error scenarios should be handled gracefully, which she tests by passing a bad input and by seeing what a tool returns when the timetable system does not answer.